A market analyst has yearly revenue figures, but the slide asks for one growth rate. She has dollar sales by company, but it asks for shares. She has three research estimates, but it has room for one number.

These are format mismatches: the data exists in the wrong form. The content mapping reference (`slide-templates.md`) in the pitch-deck skill of the Pitch Agent plugin, in Anthropic's anthropics/financial-services GitHub repository, lists five common transformations. Individual figures become a range, using the minimum and maximum from the sources. A detailed breakdown becomes a summary category. Annual figures become a CAGR (compound annual growth rate), calculated from the endpoints. Absolute values become percentages by calculating share. Multiple sources become a consensus by applying a methodology.

She calculates the CAGR from her first and last years, converts sales to shares, and derives a consensus from the three estimates.